One PNG image per page is what Claude examines when it needs to determine what each field of a fillable PDF form is for. Anthropic's pdf skill in the anthropics/skills repository provides a script for this conversion. Its first argument is the PDF file and its second is the directory for the output, and FORMS.md says to run it from that file's own directory:

```
python scripts/convert_pdf_to_images.py <file.pdf> <output_directory>
```